**How do I get my Claude API limits raised?**

*We keep running into our rate limits, and we're also close to the monthly maximum we can spend. Are those two separate processes? And what if it can't wait?*

One button covers both. In the Claude Console, go to the **Rate limits** page at platform.claude.com/spending/rate-limits and use **Request tier increase**. It handles requests for higher rate limits and for a higher monthly spend cap, which is the most your organization can spend on the API in a calendar month.

Anthropic support can raise limits too. If the need is urgent, contact support at support.claude.com. On Claude Platform on AWS the button has a different name, **Request higher limits**, and it has its own permission requirements.